**I'm pointing a workspace's transcript copies at External Storage with the Anthropic Terraform provider. I've been assuming the storage ID always begins with `estrg_`. Is that safe?**

Not in every case. On the `anthropic_beta_workspace` resource, `inference_data_privacy.transcripts_storage.external` takes an optional string, `external_storage_id`, which holds the External Storage ID. That ID starts with `estrg_`, with one exception. Through Claude Platform on AWS, storage whose `provider_config.type` is `aws` has its bucket ARN as its ID instead. The ARN has the form `arn:<partition>:s3:::<bucket_name>`, where `<partition>` is the partition of the bucket's region.

The ID can come from an External Storage resource in the same configuration:

```terraform
inference_data_privacy = {
  transcripts_storage = {
    external = {
      external_storage_id = anthropic_beta_external_storage.example_beta_external_storage.id
    }
  }
}
```

The provider is in public beta, so breaking changes may require updates to your configuration.